An outdoor-gear retailer keeps its infrastructure on Google Cloud, and its developer wants the shopping assistant to call Claude there too.

The deployment guide of the anthropics/commerce-agents repository runs `ShoppingAgent` on GCP Vertex AI by installing the extra with `pip install "anthropic[vertex]"`, authenticating with Application Default Credentials, and passing an `AsyncAnthropicVertex` client:

```python
from pathlib import Path

from anthropic import AsyncAnthropicVertex
from shopping_agent import ShoppingAgentConfig
from shopping_agent_runtime import ShoppingAgent

agent = ShoppingAgent(
    backend=your_backend,
    skills_dir=Path("shopping-agent/skills"),
    config=ShoppingAgentConfig(memory_model="claude-haiku-4-5@20251001"),
    client=AsyncAnthropicVertex(project_id="your-project", region="global"),
)
```

The `memory_model` override is needed because Vertex writes dated snapshots with `@`, while the repository default is `claude-haiku-4-5-20251001`. The shopping `model`, `claude-sonnet-5-5`, has the same id on Vertex, so it stays at its default. Memory extraction goes through the same client as the turn loop, which is why its id must exist on Vertex.